# Troubleshooting: a Claude stream fails in PHP and the handler misses it

This entry applies to the Anthropic PHP SDK. Its exception classes named here are in the `Anthropic\Core\Exceptions` namespace.

## The text stops early and nothing is thrown

When the server closes the connection partway through a stream, the PHP stream simply ends without an error. Record whether a `message_stop` event arrived while you read the events. If the loop finishes without one, treat the response as incomplete.

## An exception escapes `catch (APIException $e)`

`APIException` is the SDK's broad class for API errors, connection failures and timeouts, but a dropped stream falls outside it. A connection that drops in mid-stream raises the HTTP client's own exception, or none. With Guzzle 7, a connection reset raises PHP's `\RuntimeException`, so add a clause for it after the SDK clauses. `APIConnectionException` does not help here: it covers a client timeout or a connection failure that happens before a response arrives.

## A stream error skips `OverloadedException`

An error event is an error that the Claude API sends inside a stream that has already started. It never matches a status class or an error code's class, since its HTTP status is the stream's 200 or is missing. Catch `APIStatusException`, which handles stream error events as well as every error response, and call `getType()` to see which error it is.

## Which class matches an ordinary error response?

| Status | Class |
| --- | --- |
| 400 | `BadRequestException` |
| 401 | `AuthenticationException` |
| 403 | `PermissionDeniedException` |
| 404 | `NotFoundException` |
| 409 | `ConflictException` |
| 413 | `ContentTooLargeException` |
| 422 | `UnprocessableEntityException` |
| 429 | `RateLimitException` |
| 504 | `GatewayTimeoutException` |
| 529 | `OverloadedException` |
| Every 5xx | `InternalServerException` |